**Q: To test the advisor wiring, I set both the executor and the advisor to `claude-haiku-4-5-20251001` and got a 400. What did I get wrong?**

That pair isn't valid. With the beta advisor tool, the API returns `400 invalid_request_error`, naming the pair, when the executor doesn't accept the chosen advisor. Claude Haiku 4.5 is not among its own supported advisors; in general, an advisor must be at least as capable as both the executor and Claude Sonnet 4.6.

The only Haiku model that can advise Claude Haiku 4.5 is Claude Haiku 5.5 (`claude-haiku-5-5`). From the Sonnet family you can choose `claude-sonnet-5-6`, `claude-sonnet-5-5`, `claude-sonnet-5` or `claude-sonnet-4-6`. Change the `model` inside the `advisor_20260301` tool definition to one of those five and keep Haiku 4.5 as the top-level `model`.